**Which squads actually benefit from Claude Code?**

*I lead platform engineering and want to see who gets real mileage out of it, plus what each group spends. Can one data feed answer both?*

The Claude Code Analytics API supports both. You can follow individual and team productivity over time, monitor spending patterns and allocate costs by team or project, and identify which teams and users get the most value from Claude Code. Records are daily and identify an `actor` by `email_address` or `api_key_name`, so map those identifiers to your teams and sum each actor's records. For productivity, use `core_metrics` such as `num_sessions` and `commits_by_claude_code`. For spend, use `estimated_cost.amount`, an estimate in cents USD per model. Only usage authenticated against your Claude Console organization is covered.